Sometimes a rule for Claude's network access in Claude Tag should cover subdomains, and sometimes it should cover only certain paths on a host. A Bundle's domain entry handles both. For subdomains, use a wildcard host. For a subset of paths, add path patterns, though blocking only part of a host is less dependable and can break some tools. The Claude Tag API is a beta limited to Claude Enterprise organizations.